Every time a Slack token is renewed, an orchard's irrigation-monitoring service creates a brand-new credential store, saves the fresh tokens there, and rewrites its records to point at it. The stores are piling up.

Claude Managed Agents lets the existing credential be rotated in place. A vault holds MCP OAuth credentials, and after a token refresh the Anthropic Java SDK's beta `credentials().update` call gives one of them a new access token, expiry and refresh token:

```java
client.beta().vaults().credentials().update(credential.id(),
    CredentialUpdateParams.builder()
        .vaultId(vault.id())
        .auth(BetaManagedAgentsMcpOAuthUpdateParams.builder()
            .accessToken("xoxp-new-...")
            .expiresAt(OffsetDateTime.parse("2026-05-15T00:00:00Z"))
            .refresh(BetaManagedAgentsMcpOAuthRefreshUpdateParams.builder()
                .refreshToken("xoxe-1-new-...")
                .build())
            .build())
        .build());
```

The credential ID comes first and the vault ID is set on the builder. The orchard's service keeps one vault per grower and goes on attaching it to sessions with the same `vault.id()`.